**Learning a new thread's ID the moment it exists**

Before a client can open a subagent's own event stream in Claude Managed Agents (beta), it needs that thread's ID. The primary stream, which is the session-level one, supplies it: each time a thread comes into being, an event arrives with `session_thread_id` and `agent_name`. For threads that a workflow run starts, a `workflow_run_id` on the same event ties the thread to its run. The event type to handle is `session.thread_created`.